A `noexec` mount or an application allowlist can keep programs in home directories from running, which conflicts with Claude Desktop's default for SSH remote sessions: starting its remote server and Claude Code out of the SSH user's home directory. A policy under which root installs programs raises the same conflict. In these cases the administrator preinstalls the remote server and Claude Code on the Linux host and turns on the `sshHostProgramsPreinstalled` key.